Results may have significant gaps when brand discovery in the Brand Voice plugin runs without Google Drive, Microsoft 365 or Box, because brand documents frequently live on those three primary file storage platforms. Their absence triggers a warning about the gaps, and the warning tells the user that discovery will still go ahead. Claude is directed to give it by the plugin's `/brand-voice:discover-brand` command in Claude Cowork.